**Our NetSuite account is customised. Will a Claude for Manufacturing skill stop dead if a custom field it looks for isn't there?**

It is instructed not to. The plugin's shared guidance, "Absent is not zero, and stale is not current," recognises that customers add their own fields and that a missing one is not a failure. It singles out NetSuite as heavily customised per account. The rule for skills is never to hard-fail, meaning halt with an error, on a custom field that is not present. The skill should fall back and then report what could not be read, so the gap is named in the output.